**Planning checklist: who gets a Claude connector, and with which permissions**

Enterprise-managed auth on Claude's Team and Enterprise plans leaves these decisions to admins: which connectors are enabled, which groups or roles get them, at what access level, and which permissions Claude can request when members connect. Settle them before opening the setup screens, and know where each one is entered.

**Which connector?** Setup begins in Organization settings > Connectors. Select the connector, go to its Configuration tab and click "Set up" next to Managed authorization. Three steps follow in order: Connect, Roles and Scopes.

**Which identity source?** The Connect step asks for one: IdP-managed, which works through your identity provider, or Claude-issued, which is in beta.

**Broad rollout or a trial?** For a pilot with one team, select only that team's custom role on the Roles step and leave the built-in roles unchecked. Members on the User, Admin, Owner or Primary Owner role then go without the connector until you add them. Expanding later means clicking "Edit" next to Applied roles on the Configuration tab and adding "User, Admin, Owner, Primary owner" or further custom roles.

**Which permissions?** The Scopes step sets what Claude can request, and the selection applies to every role chosen on the Roles step.

**Does any role need less?** The Scopes step is not the place for per-role limits. Narrow the permissions on that role's Connectors tab. For example, if two custom roles share a connector and one should have fewer permissions, choose the shared set on the Scopes step and then reduce it for that one role.

Finish the setup by clicking "Save & turn on."